Claude Haiku 5.5 (`claude-haiku-5-5`), meant for high-volume, latency-sensitive tasks such as classification, extraction and routing, shares its advisor list with Claude Sonnet 5 (`claude-sonnet-5`). As executors in the beta advisor tool, where the executor consults an advisor model for guidance, both accept 15 advisors: Claude Mythos and Fable 5.2, 5.1 and 5, Opus 5.6, 5.5, 5, 4.8 and 4.7, Sonnet 5.6, 5.5 and 5, and Haiku 5.5. Neither accepts Claude Opus 4.6 or Sonnet 4.6.